Keywords and values are treated differently when a structured outputs schema is checked in Java. An unsupported constraint keyword is caught by the Claude Java SDK on the client side, with no request sent. An unsupported constraint value, for example in `"format"`, can get through and produce a remote error from the Claude API, which runs its own validation of the JSON schema. The client-side step is called local validation, and passing it doesn't guarantee that the API accepts the schema.